Converting audio, renaming episodes, uploading files: a podcast-production agent does all of it through a single tool that executes shell commands. The developer loves how rarely the agent, built on the Claude API, gets stuck. Then the producer asks for a dashboard that shows uploads separately from conversions, and the logs offer only long strings of commands and flags.

This is the tradeoff of a bash tool. It gives Claude broad programmatic leverage, enough to perform almost any action. The harness, the code that handles Claude's tool calls, receives only an opaque command string, and that string has the same shape for every action. An upload and a rename arrive looking alike. Bash is still the right starting point for breadth, so the developer keeps it for conversions and renames. Uploads move to a dedicated tool with typed arguments, which the harness can recognize and audit.